Claude Tag and Claude Managed Agents are two products that share no settings. Claude Tag runs Claude in Slack, and nothing in its admin settings at `claude.ai/admin-settings/claude-tag` configures a Managed Agent. Claude Managed Agents is the developer agent harness on the Claude Platform, and an agent defined there has no effect on how Claude behaves in Slack. Each product is configured in its own place.